A client's event stream that carries no event for ten minutes gets closed by a self-hosted Claude Managed Agents server running with default settings. Operators can lengthen or shorten this quiet period, but zero is not an accepted value, since the duration has to be above zero. The setting behind this behavior is `limits.event_stream_idle_timeout`, with default `10m` and environment variable `CMA_LIMITS__EVENT_STREAM_IDLE_TIMEOUT`.